**Q: I believe some properties in the Claude Code example settings, such as `allowManagedHooksOnly`, do nothing unless they're in enterprise settings. Correct?**

A: Correct. The example files in the `examples/settings` folder of the anthropics/claude-code repository may be applied at any level of Claude Code's settings hierarchy, but certain properties only take effect if they are specified in enterprise settings. The folder's README names three as examples:

- `strictKnownMarketplaces`
- `allowManagedHooksOnly`
- `allowManagedPermissionRulesOnly`

A file that contains these properties can still be applied at another level, but those particular properties will not take effect there. The README introduces the three names with "e.g.", so they are examples and not necessarily the full list.